Mei, a freelance developer, is telling her bot which room to enter and under what name. She typed one setting from memory, spelled "Multi" the normal way, and it doesn't match the example she is following.

In the Zoom plugin's session-join example for the Zoom Video SDK on Linux, that field is written `autoLoadMutliStream`, with "Mutli", and it is set to `true`. It belongs to `ZoomVideoSDKSessionContext`, the structure passed to `joinSession()`. The same structure carries the session name, password, display name and `token`, which holds the JWT, and the example sets `sessionIdleTimeoutMins` to 40.

```cpp
ZoomVideoSDKSessionContext session_context;
session_context.sessionName = sessionName;
session_context.sessionPassword = sessionPassword;
session_context.userName = userName;
session_context.token = jwtToken;
session_context.sessionIdleTimeoutMins = 40;
session_context.autoLoadMutliStream = true;
```

Mei copies the spelling exactly as shown.